**TaskOutputTool and asynchronous work in Claude Code 2.0.64**

TaskOutputTool is a unified Claude Code tool introduced in version 2.0.64, where it took the place of two tools that were unshipped: AgentOutputTool and BashOutputTool. In that version, agents and bash commands became able to run asynchronously and send messages that wake up the main agent. The release also made auto-compacting instant.